**Q: One of my best items sold nothing for a while, but only because the shelf was empty. How does the inventory planner read a gap like that?**

A: It reads the gap as a stockout. One of the data quality checks in the inventory-planner skill, part of Anthropic's Small Business plugin, looks for zero-sales stretches that coincide with zero stock. The skill states the interpretation plainly: "These are stockouts, not demand." Those empty days are therefore not taken as a reading of how much customers wanted the item. The check runs before any math, and the skill reports what it finds. The topic is covered further in the skill's reference file `velocity_and_reorder.md`.